**Q: Printing one log line per todo event got messy fast. What I'd really like is a little panel in my app that always shows where Claude is. How should I structure that with the Claude Agent SDK?**

Keep state instead of logging events. Write a `TaskTracker` class that watches the assistant stream for `tool_use` blocks named `TaskCreate` and `TaskUpdate`, stores tasks in a map keyed by task ID, and rerenders a progress summary on every change. In TypeScript, its core looks like this:

```typescript
type Task = { subject: string; activeForm?: string; status: string };

class TaskTracker {
  private tasks = new Map<string, Task>();
}
```

The session needs the Task tools. From Claude Code v2.1.268 they are on by default only for Claude Opus 4.7, Claude Sonnet 4.6, Claude Haiku 4.5 and earlier models. For other models, one way to opt in is setting `CLAUDE_CODE_ENABLE_TODO_TOOLS=1` in the `env` option.